**Q: I'm new to Claude for Teachers. If I ask it to differentiate my English lesson without saying which levels I want, is it supposed to guess or ask me?**

It is supposed to ask, once. Anthropic's `k12-lesson-differentiation` skill (GitHub repository anthropics/k12-teacher-skills) covers this in rule R8, "Scope and defaults," of its English language arts reference. When tier scope is unspecified, Claude is told to ask ONE combined question before generating:

> "I'll differentiate this into below / at / above grade-level tiers — are those the right three? And any specific learner needs I should know about (ELL levels, IEP goals)? If not, I'll apply UDL defaults (sentence supports and vocabulary support across all tiers)."

UDL means Universal Design for Learning. If you have already specified the scope, the rule says to apply defaults silently and proceed.